The claude-desktop-buddy firmware, which runs Anthropic's example desk pet for the Claude desktop apps, targets ESP32 with the Arduino framework. As written, it depends on the M5StickCPlus library for its display, IMU and button drivers. Running it therefore takes either an M5StickC Plus board or a fork that swaps those drivers for a different pin layout.